**Four groups of Plugins API reads**

Plugins API reads, part of the Admin API, fall into four groups for a Claude Enterprise Compliance Access Key that has `read:compliance_org_data`:

* Plugins: list them, or retrieve one.
* Versions: list a plugin's versions, retrieve one version, or download that version's files.
* Installation settings and shares: list each for a given plugin.
* Plugin marketplaces: list them, or retrieve one.

All four groups are open to the key for as long as the Compliance API is on.